**Two permissions for migrated scheduled tasks**

Scheduled tasks involve two prompts when a user moves Claude Desktop from a cloud provider to Claude Enterprise. On a Mac, the operating system may request access to Documents, and granting it lets the scheduled tasks migrate. Later, one of those tasks may request permission to use a tool, and the option to pick in that prompt is **Allow for all scheduled runs**.